**How the Claude API represents an enabled or disabled Compliance Settings state**

Enabled and disabled are the two states that the Claude API defines for Compliance Settings, and each has its own object with a `type` field.

```
ComplianceSettingsStateEnabled object
  type: "enabled"     (default: enabled)

ComplianceSettingsStateDisabled object
  type: "disabled"    (default: disabled)
```

In both objects the default matches the state being described. The type that covers either object is named `ComplianceSettingsState`.